The team behind a podcast-editing tool splits its backend in two: one process waits for jobs, and a launch script starts an isolated container for each. Since they gave the agent long-term notes on each show's style, jobs fail with `the work item carried no sessions token`.

Their agent runs on Claude Managed Agents (beta) in a self-hosted sandbox, and the notes live in a memory store. The SDK's `EnvironmentWorker` (Python, TypeScript or Go) inside the container is missing the per-session secret. The fix is to have the launch script forward the environment variable `ANTHROPIC_WORK_SECRET` into the sandbox, which is where the worker's `handle_item()` method (`handleItem()` in TypeScript, `HandleItem()` in Go) falls back to for that secret.

The advice differs for an in-process worker, one that polls and runs work in a single process. If that kind of worker still logs the message, the step to take is contacting support.